**Filtering a project list by user**

When a project listing should cover specific users instead of everyone, the Compliance API needs those users' IDs. They come from `GET /v1/compliance/organizations/{org_uuid}/users`, whose path carries the organization's UUID. With the IDs in hand, supply them as an array of strings on a call to `GET /v1/compliance/apps/projects` (List projects), through the optional query parameter `user_ids[]`.